An engineering director watches each improvement to her company's AI agent take weeks of her team's time. She wants to know whether another company has found a faster cycle of testing and improving.

Replit reports one. Replit Agent is backed by an offline/online evaluation loop, and Michele Catasta, President & Head of AI at Replit, covered it in his session at Anthropic's Code with Claude event in San Francisco. The session's description says the loop "turns weeks of engineering into compounding overnight gains," meaning improvements that arrive overnight and build on one another. That wording is the description's claim about Replit's own product.

Catasta presented the loop together with ViBench, a public vibe-coding benchmark that scores whether the generated app works. The director can hear both through the "Watch recording" link on the session's claude.com page.